**The intent.md template**

The `intent.md` template is the organization's agreed format for the Markdown proto-spec in Anthropic's AI-native SDLC playbook. Once brainstorming is finished, the originator asks Claude to write the result as `intent.md` using that template. It can be encoded as a skill, set up by a technical team member and signed off by a lead. The template can cover the problem, proposed outcome, affected users and systems, constraints, and open questions.